**Progress UI for workflow runs: which event has labels?**

*Claude Managed Agents, dynamic workflows. I want to show users what the run is called and what its stages are. Source of those labels?*

Use `workflow_run.created`. For a dynamic workflow run in Managed Agents (beta), this event gives the name and description of the run and the names and descriptions of its phases, which are the stages you mean. It also carries `workflow_run_id`, the same ID that `workflow_run.status_ended` reports when the run ends.

One limit affects your labels: the event cuts names to 64 characters. A longer name that the agent wrote arrives shortened, so it can differ from the full name in a copy of the workflow that the agent prints later. The event does not contain the workflow text.